There is exactly one chance to copy the 32-byte value that lets your server verify Claude Managed Agents webhook deliveries: it is shown once, at creation, and not again. Save it right then, since the SDK's `client.beta.webhooks.unwrap()` method needs it to check signatures. You can recognize the value by its opening characters, `whsec_`, which mark it as the endpoint's signing secret.